The crew-dispatch assistant at a moving company books a truck through a slow tool. The code told Claude that the booking was in progress, then that it was confirmed, and ten minutes later it tried to add the driver's name to the same call. That request came back rejected.

With async tools in the Claude Messages API, a call starts with a running result (`status: "running"`) and ends with a final result. Nothing more is accepted after the final one. A third `tool_result` in that position returns a 400 `invalid_request_error` containing `was sent after the call ended`, before Claude is called.

The fix is to drop the result that came after the final one and resend. Claude won't receive the driver's name from the dropped block, so if it matters, return it from a later tool call, such as one that reports the booking's status.